The "Base directory for this skill", shown when the Claude API skill loads, is the root for its eval report builder paths. The flow directory `.claude/hillclimb/<flow>/` is relative to the user's project instead, so the base directory is spelled out in full with no `cd` into it. This snippet prefers the full builder and falls back to the lite one, and `bun` works in place of `node`:

```bash
R="<base directory>/shared/evals/report"
B="$R/build-report.mjs"; [ -f "$B" ] || B="$R/build-report-lite.mjs"
node "$B" .claude/hillclimb/<flow>/
```